Is it safe to resend a workspace request that only partly worked? On the Claude Platform Admin API, with Enterprise Frontier Safeguards (beta), the response decides. If it warns that some changes might be saved while others aren't, act on its message and resend, knowing that saved changes won't be applied twice. One response forbids a resend: a create request made the workspace without completing, so repeating it would leave you with a duplicate. That case is identified as `workspace_created_incomplete`.